**New hire here. I was given read-only rights on Claude Platform on AWS and could pull down a skill's contents. Is that a misconfiguration?**

No, that's expected. The `GetSkill` IAM action covers four routes, and the last one downloads content:

```text
GET /v1/skills/{id}
GET /v1/skills/{id}/versions
GET /v1/skills/{id}/versions/{version}
GET /v1/skills/{id}/versions/{version}/content
```

A read-only principal can therefore download skill bytes as well as list skills.

For context, four other actions govern skills under the `aws-external-anthropic` prefix. `CreateSkill` authorizes `POST /v1/skills`, `ListSkills` authorizes `GET /v1/skills`, `DeleteSkill` authorizes `DELETE /v1/skills/{id}`, and `UpdateSkill` handles creating and deleting individual versions.